**`confirm` omitted: what the computer toolset runs**

`confirm` is the callable through which a developer approves calls in the computer toolset, a beta feature of the Claude Python and TypeScript SDKs. With it, the SDK executes each call that it approves. Without it, the SDK executes all calls, clicks included. There is no fallback prompt, because the SDK itself asks no one. Each computer tool that your driver (your desktop-operating class) implements starts out on. Leaving `confirm` off is possible only when the driver has no active `type`, `key` or `hold_key`, since those tools require it unless `configs` turns them off.